# Pull request: add a conversion step for async call histories

**Why.** Several Claude Messages API errors about async tools are fixed by turning async calls into ordinary calls, each with exactly one final result. This change adds a function for that. It accepts an optional call, because a fix that names one call should be applied to that call alone.

**Terms.** A running result is a `tool_result` with `status: "running"`; a late result follows an earlier result of the same call.

**What the function does.**

- Requires each targeted call to have ended. The caller waits for the final result or ends the call itself.
- Overwrites the call's first result with one final result holding the output Claude should keep, without any text saying the call is running.
- Deletes the call's late results and any `user` message this empties.
- Appends a `user` message when the history would otherwise end on Claude's response.
- Removes the wait tool from `tools` only when the fix asks for it, along with every `tool_addition` or `tool_removal` block referring to it. Old wait calls and their results can stay, so they are left untouched.

**Side effects for reviewers.** History edits invalidate the prompt cache from the first edited message on. Removing the wait tool invalidates it from the start. With thinking blocks in the responses, these edits can fail the prefix check.

**Threads.** On a message thread the function runs on our own copy, and the caller replays the conversation in a new create request.

**Out of scope.** Batch processing doesn't support async tools. A batched request with the wait tool or a `tool_result` `status` field ends as `errored` and returns no 400; such requests belong outside a batch.